**Q: Once a forward proxy is configured for a Claude Enterprise MCP tunnel, will traffic to my internal MCP servers go through it too? I'm drafting a `NO_PROXY` list just in case.**

You can drop the list. Only connections to Anthropic use the forward proxy, so `NO_PROXY` isn't needed. Leave `HTTP_PROXY` unset as well.

The one variable to set is `HTTPS_PROXY`, and two parts of the tunnel stack need it: the setup component and the tunnel client. Despite the variable's name, the address begins with `http://`, as in `http://proxy.example.corp:3128`. All of this applies only when your network has a forward proxy. If it has none, skip the forward proxy values entirely.